Patient data held in a separate environment that Claude cannot access, and strict limits on agent actions while controls were being established, shaped the security side of the Claude Enterprise rollout at League. Signy Roland, the healthcare company's AVP of AI Transformation, said "it took us less than a quarter to stand up all of the security things we needed to become AI-native." Access itself came faster. Anthropic's case study reports that a contract signed on a Friday was followed by all of League going live by Monday.